**From edit to pull request: a plugin version's timeline**

This sequence traces a plugin change through the GitHub repository anthropics/financial-services, as its CLAUDE.md describes the process.

**The edit.** A contributor changes markdown files directly, and the changes take effect immediately. Commands are tried out with the `/plugin:command-name` syntax.

**The check.** Running `python3 scripts/check.py` has a side effect: the script installs a `pre-commit` hook by itself, through `git config core.hooksPath .githooks`. No Husky or Node is involved.

**The commits.** The hook patch-bumps the `version` field in a plugin's `.claude-plugin/plugin.json`, the metadata file that also carries the plugin's name, description and component discovery settings. The target is a branch exactly one patch ahead of `main`, so the version is bumped once rather than per commit. A single commit can skip the hook:

```
git commit --no-verify
```

**The pull request.** A GitHub Action named `version-bump` enforces the same one-patch-ahead rule on pull requests, as a backstop to the local hook. The bump logic lives in `scripts/version_bump.py`.

**Delivery.** A plugin's `version` gates update delivery to already-installed users, which is the reason CLAUDE.md attaches to the rule.

`plugin.json` describes a single plugin, while two other files look across all of them. `marketplace.json` is the marketplace manifest that registers every plugin with its source path, and `mcp-categories.json` holds the canonical MCP category definitions that plugins share. Files matching `*.local.md` carry user-specific configuration and are gitignored.